**How could I tell whether something between my app and the Claude API is eating the thinking-binding beta header?**

Two error messages give it away. If a proxy or library removes `anthropic-beta: thinking-binding-controls-2026-08-01`, the 400 saying a thinking block is bound to a different conversation will keep including this sentence even though your code set the header:

```text
That setting requires the `thinking-binding-controls-2026-08-01` value in the `anthropic-beta` header.
```

The second sign is a separate error ending in `block_binding: Extra inputs are not permitted`. That one has another possible cause: thinking being off on the request. Confirm that `thinking.type` is `"adaptive"` before blaming the intermediary, then compare what it forwards with what you sent.